**Briefing: how the CrowdStrike Falcon Foundry plugin handles platform rules**

**Subject.** CrowdStrike Falcon Foundry is a plugin in the Claude plugin marketplace on claude.com. It gives Claude development skills for cybersecurity applications on the CrowdStrike Falcon platform, including collections, functions, workflows, UI development, API integration, security patterns and debugging workflows.

**The claim.** Its listing says that the plugin enforces platform-specific patterns that are difficult to learn from documentation alone. Two components are named alongside that claim.

**CLI guard hook.** This component validates commands in order to prevent common failures. The listing gives two examples of such failures. One is a command that is missing the `--no-prompt` flag. The other is creating directories by hand, which bypasses the manifest.

**Skill router.** The router acts earlier than the work itself. It detects Foundry-related intent and loads the right skill before Claude starts working.

**Cross-cutting concerns.** Three further topics are covered by the plugin:

- Security patterns address OAuth scope hardening and input validation.
- Troubleshooting of deploy errors and manifest errors follows a systematic approach.
- Serverless functions that call Falcon platform APIs get correct patterns for doing so with gofalcon and FalconPy, two SDKs from CrowdStrike.

**Where the manifest appears.** The manifest figures in two of these protections. The guard hook works to prevent manually created directories from bypassing it, and the troubleshooting coverage deals with manifest errors when they occur.